Kourosh Aziz runs nightly `claude -p` jobs on Vertex AI and a Python Agent SDK service, and neither sets a permission mode. After an update he wants to know which mode they start in.

Claude Code 2.1.285 changed `claude -p` and Python Agent SDK sessions on third-party providers, or with telemetry off, to start in auto mode when no permission mode is configured, matching interactive sessions. Passing `--permission-mode` still overrides that, so Kourosh adds the flag to any job that should use a different mode.

He may also see a prompt at his own terminal. The same release extended the one-time offer to make auto mode the default permission mode to third-party providers and telemetry-off setups, shown when user settings default to another mode.